**`stream.get_final_message()` beside a live fragment loop (Python)**

`stream.get_final_message()` in the Anthropic Python SDK returns a message whose `tool_use` blocks hold the complete input, so the event loop is free to react to fragments without joining them:

```python
# inside: with client.messages.stream(...) as stream:
for event in stream:
    if event.type == "input_json":
        print(event.partial_json, end="", flush=True)
final_message = stream.get_final_message()

for block in final_message.content:
    if block.type == "tool_use":
        print(f"Complete tool input: {block.input}")
```

Reacting to each piece of Claude's streamed tool input and assembling the whole are separate concerns. The loop handles the first, and where an accumulator helper is used, the SDK handles the second.